The connection that a conversation was saved under, such as a gateway URL, decides whether Claude for M365 lists it after the earlier store is restored on Windows. This applies to third-party platform deployments without a Claude account sign-in. Restored conversations from a different connection, for example an earlier gateway URL, are listed only when that connection is used again. Signing out in order to change the connection deletes Outlook conversations, and restored ones are deleted along with the rest.